Conference organizers upload program booklets as PDFs, and an event app wants each session block to be tappable. The developer sent the files through Claude's PDF support, asked for boxes, and has tried several scale factors without getting them to line up.

PDF support rasterizes pages, meaning it turns them into images, on the server at dimensions the developer doesn't control. The coordinates Claude returns therefore can't be reliably mapped back onto the page.

For boxes or points on PDF content, take over that step. Rasterize each page to an image in the app's own pipeline. Pre-resize it to the size Claude would process: within 1,568 px per edge and 1,568 visual tokens on the standard resolution tier, or 2,576 px and 4,784 tokens on the high-resolution tier. Upload that image and ask for pixel coordinates, which then map one-to-one onto the image the app holds.